**How do I put together the request itself in the Rust SDK, meaning the model and my prompt?**

Use `MessageCreateParams::new`, which builds a message request in the Anthropic SDK for Rust (the `anthropic` crate from 0.1.0, currently a public beta):

```rust
use anthropic::types::messages::{MessageCreateParams, MessageParam, Model};

let params = MessageCreateParams::new(
    Model::ClaudeOpus5_6,
    [MessageParam::user("Hello, Claude")],
    1024,
);
```

The first argument selects the model with a `Model` value, here `Model::ClaudeOpus5_6`. The second holds the messages, and `MessageParam::user(...)` creates a user message from your text. The third argument in this example is the number `1024`. Building `params` is a separate step from sending it: you pass the value to `client.messages().create(params).await?` to make the call to the Claude API.